**Debug lines for `${CLAUDE_PLUGIN_ROOT}` and plugin resources**

`${CLAUDE_PLUGIN_ROOT}` is the environment variable that gives Claude Code plugin commands a portable path to plugin files. The examples in plugin-dev's command-development skill suggest adding debug output to a command to verify that the variable expands:

```bash
!`echo "Plugin root: ${CLAUDE_PLUGIN_ROOT}"`
```

To check that the plugin's resources exist, they suggest listing its folders:

```bash
!`ls -la ${CLAUDE_PLUGIN_ROOT}/scripts/`
!`ls -la ${CLAUDE_PLUGIN_ROOT}/config/`
```

All three lines use the bash-execution syntax of slash commands.